A lab's simulation assistant needs scientific libraries that exist only in the group's own container image. Before pointing the agent at that image, the research engineer wants to know which extra command-line tools to install.

A custom sandbox image for workers on a self-hosted Claude Managed Agents server needs four packages. A worker is the process that runs the agent's tools inside the session's container.

* Git, version 2.38 or later
* `curl`
* `jq`
* ripgrep, which the worker's `grep` tool uses for its searches

The lab deploys on Kubernetes, which adds a fifth requirement: an `nc` that supports `-z`, `-w`, and IPv6. The sandbox's startup checks use it, so the engineer should confirm that the installed `nc` handles both flags and IPv6. Packages are only part of the image's needs. It also takes shell settings and two wrapper scripts from the release archive.